# Worked example: creating a Claude Tag Bundle after a timeout

In the Claude Tag beta API, a Bundle is an organization object with a name, a description and instructions, and it can grant Claude Plugins, GitHub repositories, credentials and domains. Suppose an administrator's script creates a Bundle for a support team.

The script sends Create Bundle:

```
POST /v1/organizations/claude_tag/bundles
```

A successful request produces an empty starting point. The new Bundle grants nothing and is not attached to anything. Had the organization already held 400 or more Bundles, the request would have returned 400.

In this case the connection times out, and the script cannot tell whether the Bundle was created. Sending the request again straight away is risky. A `display_name` does not have to be unique, so two Bundles can share one, and a second request makes a second Bundle.

After a timeout or a 5xx error, the correct sequence is to wait briefly, then list the Bundles, and only then consider resending:

```
GET /v1/organizations/claude_tag/bundles
```

List Bundles returns the organization's Bundles newest first by `created_at`, which puts a recently created Bundle near the start of the results. A Bundle that Claude Tag manages for itself is left out of this list.

If the support team's Bundle appears, the first request went through and the script moves on with that Bundle. If it is absent, the script sends Create Bundle once more.